**Getting task tracking, workplace memory and a dashboard set up**

Someone who wants Claude to keep a task list, remember workplace terminology and show a dashboard starts by registering Anthropic's plugin repository as a marketplace:

```
claude plugin marketplace add anthropics/knowledge-work-plugins
```

With the marketplace in place, a second command fetches the plugin itself:

```
claude plugin install productivity@knowledge-work-plugins
```

These two steps are the installation procedure given in the README of Anthropic's productivity plugin, which lives in the knowledge-work-plugins repository on GitHub.